A chatbot-only app for Zoom Team Chat should authenticate with the grant type `client_credentials` on a General app, according to the Zoom plugin's `zoom-oauth` skill. This is a chatbot-scoped Client Credentials Grant. It differs from Account Authorization, which shares that industry name but uses `account_credentials` on a Server-to-Server app. The chatbot use case goes by the name Client Authorization.